The graded artifact, meaning the one that a grade depends on, is the single piece of a run's artifacts that a supplementary hillclimb results page displays inline. Such a page is built beyond `report.html` while a Claude app is improved in rounds against an eval. One exception overrides the inline allowance: if the artifact belongs to the test split, the held-out cases that the session proposing changes must not see, the page links to its file and does not embed it.